The pre-release checklist in `marketplace-considerations.md`, a reference of the plugin-dev plugin's command-development skill in anthropics/claude-plugins-official, is meant for Claude Code slash commands headed for a marketplace. It is divided into five categories: Functionality, User Experience, Distribution, Quality and Support. The first category, Functionality, covers three platforms along with arguments, errors and edge cases:

```markdown
Functionality:
- [ ] Works on macOS
- [ ] Works on Linux
- [ ] Works on Windows (WSL)
- [ ] All arguments tested
- [ ] Error cases handled
- [ ] Edge cases covered
```